`https://api.anthropic.com/v1/sessions/$SESSION_ID` is one URL with two operations in Claude Managed Agents (beta). `GET` returns the session's details, and `DELETE` deletes the session. Neither request has a body, and both use the common headers:

```bash
HEADERS=(
  -H "Content-Type: application/json"
  -H "x-api-key: $ANTHROPIC_API_KEY"
  -H "anthropic-version: 2026-10-21"
  -H "anthropic-beta: managed-agents-2026-04-01"
)

# Details
curl https://api.anthropic.com/v1/sessions/$SESSION_ID "${HEADERS[@]}"

# Delete
curl -X DELETE https://api.anthropic.com/v1/sessions/$SESSION_ID "${HEADERS[@]}"
```